**Block's model auto-selector**

Block's auto-selector is a tool that helps employees choose which model to use and when. Bradley Axen, Head of AI Capabilities, said in October 2026 that Block had been building it. The need arose from broad access: Block gave anyone in a technical role full access to the most frontier models, because a big part of its strategy is to always be working at the edge of what's possible. Axen said that using Claude Fable 5 to fix a typo in a README is "a very bad use of resources."